**A failed ticket that looked like a success**

Hannah's facilities agent runs model-written TypeScript that files repair tickets through a Model Context Protocol (MCP) server. One ticket was rejected, yet the script's `catch` block never ran and the summary reported success.

The cause is how MCP reports tool errors. They arrive as a successful response with `isError: true` rather than as a transport failure. In MCP programmatic tool calling, where the model's code runs in a sandbox and calls typed wrapper functions that the host generates from tool schemas, those wrappers should convert such a response into a thrown exception. Once Hannah's generated wrappers throw whenever `isError` is `true`, model-authored code can use ordinary `try`/`catch`:

```typescript
try {
  await ticketing_createIssue({ title: "Leaking tap", priority: "medium" });
} catch (err) {
  console.log(`Ticket not filed: ${err}`);
}
```

The printed line returns to the model as sandbox output.